**Tunnels API and the Admin API tunnel endpoints**

The Tunnels API of the Claude API, with endpoints such as `GET /v1/tunnels/{tunnel_id}` for fetching an MCP tunnel, supersedes the Admin API endpoints at `/v1/organizations/tunnels`. Those Admin API endpoints remain available during a migration window. The Tunnels API itself is in research preview: it requires the `anthropic-beta: mcp-tunnels-2026-06-22` header and may change without a deprecation period.